**Q: I saw something called Bitdefender while browsing the Claude marketplace. What is it for, and does it cost anything?**

The Bitdefender connector is listed in the Claude marketplace on claude.com, and its page has an "Add to Claude" button for adding it. Its listing describes it as a collection of free tools. According to that listing, the tools help users avoid three kinds of online threat: malware, phishing attempts and counterfeit websites. That description of their purpose is the listing's own claim. The collection includes a Link Checker, a phone number checker, a Password Generator, a Digital Footprint Checker and Product Recommendations.